Priya leads a small team that is about to embed video meetings in a Mac desktop app, and she wants a short outline of what the app must do from launch to quit, plus a list of where things tend to break. Anthropic's knowledge-work-plugins GitHub repository has one. Under `partner-built/zoom-plugin` sits the Zoom plugin, a Claude plugin for planning, building, and debugging Zoom integrations. Its Meeting SDK skill includes a reference titled macOS Lifecycle Workflow, at this path:

```
partner-built/zoom-plugin/skills/meeting-sdk/macos/concepts/lifecycle-workflow.md
```

The document suits her purpose because it has exactly two parts. One is a six-step core sequence for a Zoom Meeting SDK app on macOS, running from app startup to process teardown. The other names four failure domains, the areas in which such an integration goes wrong. Priya can plan the build around the six steps and the test cases around the four domains.